**How archive and delete differ in reporting run endings**

Whether you can learn how open dynamic workflow runs ended depends on how you removed the Claude Managed Agents session (beta). If a delete is accepted, nothing tells you: the end of the session's runs is reported by no `workflow_run` event. If an archive is accepted, a record exists, but only in the session's event list, since the stream doesn't deliver it. Listing the events shows `phase_ended` for a phase that was still open, and `workflow_run.status_ended` for each run the archive ended, whose result is `result.type: "stopped"`.